**Q: Before I build anything, can I see what Claude's sentiment output looks like for a mixed review?**

Here is a recorded run from the Claude Cookbook's recipe on extracting structured JSON with tool use (April 3, 2024). It used the Anthropic Python SDK, the model `claude-haiku-5-5` and a custom tool named `print_sentiment_scores`, whose schema asks for three scores described as ranging from 0.0 to 1.0.

The input was: "The product was okay, but the customer service was terrible. I probably won't buy from them again." Claude filled in the tool with:

```json
{
  "positive_score": 0.1,
  "negative_score": 0.7,
  "neutral_score": 0.2
}
```

The negative score was highest at 0.7, followed by neutral at 0.2 and positive at 0.1.